The team behind a travel itinerary builder asks Claude for day plans as JSON, using structured outputs on the Claude API to hold replies to a schema. When a reply came back marked `schema_enforcement_failed`, an engineer assumed that the request was malformed and started rewriting it.

No rewrite is needed at this point. The stop reason, which models later than Claude 5.5 can return when output doesn't match the schema, leaves the request valid, so an identical attempt can succeed. After discarding the failed response, the application's own code should send the request a second time. If the work happens on a message thread, the resend goes in a new create request.

One side effect deserves planning. Any server tools in the request might already have run during the failed attempt, and they can run once more on the retry.